# Worked example: from JSON result to rendered widget with the MCP Inspector

Suppose an agent must review `get_pros`, an MCP App at `https://example.com/mcp` that takes a `zip` argument. An MCP App is a Model Context Protocol tool with a UI widget. The plan uses the MCP Inspector's CLI for anything that returns JSON and saves the browser for the widget itself.

First, the agent fetches the complete result payload with no browser involved:

```bash
mcp-inspector --cli --transport http --server-url https://example.com/mcp \
  --method tools/call --tool-name get_pros --tool-args-json '{"zip":"10001"}' --format json
```

Next it starts the web Inspector a single time, bound to loopback, with a session token it generated:

```bash
TOKEN="$(openssl rand -hex 24)"
HOST=127.0.0.1 CLIENT_PORT=6274 MCP_SANDBOX_PORT=6275 \
MCP_AUTO_OPEN_ENABLED=false MCP_INSPECTOR_API_TOKEN="$TOKEN" \
mcp-inspector --web &
```

Fixing the sandbox port at `6275` keeps the address of the app's UI known, since that UI is served separately from port `6274`.

A single deep link then leads to the rendered widget. The `appArgs` value is the tool's arguments as base64url-encoded JSON, here `{"zip":"10001"}`:

```
http://127.0.0.1:6274/?serverUrl=https%3A%2F%2Fexample.com%2Fmcp&transport=http&autoConnect=<TOKEN>&openApp=get_pros&appArgs=eyJ6aXAiOiIxMDAwMSJ9&autoOpen=<TOKEN>
```

Both `autoConnect` and `autoOpen` must equal the session token. `autoOpen` triggers a tool call directly from the URL, so it sits behind the same gate.

Finally, the agent polls `[data-testid="connection-status"]` rather than sleeping. Its `data-deeplink` attribute should read `parsed`. A value of `rejected` means the link was refused, and `none` means no link was given. The `data-status` attribute takes the values `disconnected`, `connecting`, then `connected` or `error`, and `data-error-message` supplies the detail of a failure.